**Consumer Terms of Service and Privacy Policy for personal Microsoft account connections**

Anthropic's Consumer Terms of Service and Privacy Policy govern a personal Microsoft account connection made through Claude's Microsoft 365 connector on Free, Pro, Max, and Ultra plans. A personal Microsoft account is one such as Outlook.com, Hotmail, Live, or MSN. Those four plans are the ones that offer the personal account option, which isn't shown on Team and Enterprise plans.